**Resetting a timer on every stream event**

*Our Claude eval runner streams responses and resets a countdown whenever anything arrives. I've always considered that the right way to detect hangs. Any holes?*

There is a significant one. A hung streaming connection can keep emitting keepalives indefinitely, and that defeats any timer based on inactivity. The case holds its concurrency slot while making no progress.

What reliably reclaims the slot is a hard wall-clock ceiling on total time per case, independent of whether the stream looks alive. When it fires, the slot is freed and further retries stop. Know its limit, though: the ceiling can't abort the underlying request, so the timed-out call may keep running in the background. Fail the case and record it as a timeout.